**`repository_id`, `repository_owner_id`, `ref`, `event_name`: the four pinned claims**

These four claims make up the recommended `claims` object in the `match` of a GitHub Actions federation rule in the Claude Admin API. Next to them sits `audience`, which the workflow must request. The rule uses claims and not `subject_prefix`, since GitHub writes the subject (`sub`) in several formats. Any job started by a push to main matches, so protect main. The value below goes to `client.beta.organization.federation.rules.create()` in the Python SDK, which needs an `org:admin` OAuth token.

```python
match={"audience": "https://api.anthropic.com",
       "claims": {"repository_id": "<repo-id>", "repository_owner_id": "<owner-id>",
                  "ref": "refs/heads/main", "event_name": "push"}}
```